**Reference card: models, platforms and retention for Managed Agents memory stores**

Memory stores are the Claude Managed Agents feature for persisting an agent's text documents across sessions. Status: beta on every platform that offers them.

**Supported models**

| Family | Model IDs |
|---|---|
| Haiku | `claude-haiku-5-5`, `claude-haiku-4-5-20251001` |
| Sonnet | `claude-sonnet-5-6`, `claude-sonnet-5-5`, `claude-sonnet-5`, `claude-sonnet-4-6` |
| Opus | `claude-opus-5-6`, `claude-opus-5-5`, `claude-opus-5`, `claude-opus-4-8`, `claude-opus-4-7`, `claude-opus-4-6`, `claude-opus-4-5-20251101` |
| Mythos | `claude-mythos-5-2`, `claude-mythos-5-1`, `claude-mythos-5`, `claude-mythos-preview` |
| Fable | `claude-fable-5-2`, `claude-fable-5-1`, `claude-fable-5` |

**Platforms.** There are four: the Claude API, Amazon Bedrock, Claude Platform on AWS, and Claude Models on Google Cloud (Anthropic managed).

**Self-hosted environments.** Two of the four restrict them. A session on a self-hosted environment can't attach a memory store on Claude Platform on AWS, and the same combination is unsupported on Claude Models on Google Cloud (Anthropic managed). Where self-hosted sandboxes do work with memory, the store isn't mounted live. Your environment worker downloads each attached store into the sandbox ahead of the agent's tool runs, then keeps the downloaded copy synchronized with the store.

**Data retention.** Zero data retention (ZDR) doesn't cover memory stores, apart from one case: self-hosted Managed Agents under Legacy ZDR. A session is a stateful resource, so its transcript stays in place until you delete it.

**Reading the card.** An agent on `claude-sonnet-5-6` running in a self-hosted environment on Claude Platform on AWS passes the model check and the platform check, yet it still can't use a memory store because of the self-hosted restriction.